**A note to a new teammate on how our bots run**

Welcome. Our bots run on Claude Managed Agents, which is in beta. Raw HTTP calls to the endpoints below need `anthropic-beta: managed-agents-2026-04-01`, and the SDKs add that header themselves for `client.beta.agents.*` and `client.beta.sessions.*`.

Learn the order of calls first. You cannot open a session without an agent, meaning a saved agent configuration, so the agent is always step one:

```
POST /v1/agents                          # CreateAgent
POST /v1/sessions                        # CreateSession
POST /v1/sessions/{session_id}/events    # SendEvents: the user message
```

We already have several agents, so look around before you save another. ListAgents (`GET /v1/agents`) shows them, GetAgent (`GET /v1/agents/{agent_id}`) gives the details of one, and ListAgentVersions (`GET /v1/agents/{agent_id}/versions`) lists its versions. In Python and TypeScript these are `client.beta.agents.list`, `client.beta.agents.retrieve` and `client.beta.agents.versions.list`.

Once a session exists, everything you tell it goes through SendEvents, whether that is a user message or a tool result. To hear back you have two options. StreamEvents (`GET /v1/sessions/{session_id}/events/stream`) pushes events over SSE (server-sent events), and ListEvents (`GET /v1/sessions/{session_id}/events`) lets you poll for them.

One call needs a second pair of eyes: ArchiveAgent, `POST /v1/agents/{agent_id}/archive`. It leaves the agent read-only permanently. Sessions that already use the agent continue, but nobody can create a new session that references it, and the API has no unarchive. Ask in the team channel before you archive anything that you did not create yourself.